Getting every people manager onto one process, with one framework, one set of rating language and one template, takes two moves in Claude Cowork: refine the skill, then share it. If the first version quotes ratings or fills in the template differently than you want, a few minutes of conversation can fix that, as long as the updated skill is saved afterward. The request can be as short as this one for /manager-review:

```
Edit the /manager-review skill with my feedback.
```